**`usage.list_cost` on a Managed Agents session thread**

`usage.list_cost` is the cumulative cost of a session thread across all turns, priced at public list rates, in the response of Archive Session Thread (Claude API, Managed Agents beta). The example shows an object with a string `amount` and a `currency`:

```json
{"amount": "2500", "currency": "USD"}
```

The field is absent until cost tracking is available for the thread. Per-thread costs do not sum exactly to the session's `usage.list_cost`, since each figure is rounded to the nearest cent independently and the session figure also includes session runtime.